**Some tool events in my Claude Managed Agents session show `evaluated_permission: "ask"` and others don't. What determines that?**

The tool's permission policy. A call is marked `"ask"` in two situations: the policy is `always_ask`, or the policy is `auto` and no determination was reached for that call. So an agent configured with `permission_policy: { type: "auto" }` can still produce calls that need your decision.

An `"ask"` call is paused, and it stays paused until your client answers. In TypeScript, you answer through `client.beta.sessions.events.send` with a `user.tool_confirmation` event whose `result` is `"allow"` or `"deny"`. If nobody is watching the run, answer `"deny"`, and never allow every paused call.